**"Recover a cluster that upgraded first"**

"Recover a cluster that upgraded first" is the procedure for a GKE cluster that runs self-hosted Claude Managed Agents and reached 1.37.2-gke.1325000 while its move to the `v1beta1` Agent Sandbox API was unfinished. It opens with a listing of API versions:

```bash
kubectl api-versions | grep agents.x-k8s.io
```

The output selects the fix. Whichever fix you apply, the procedure closes with checking the migration, where a new session and an older one each run a command.